**Personal benchmark**

A personal benchmark, as taught in the Claude Academy course AI Fluency for Scientists (beta), is a repeatable way to measure whether AI is getting better at the tasks a person cares about. The course's reasoning is that new models come out often and their public scores say little about one's own work. With a personal benchmark ready, a scientist can tell in minutes whether a newly released model is better at that work.